# Decision Guide: Choosing a Deal Tool in the Investment Banking Plugin

Anthropic's Investment Banking Plugin, part of the anthropics/financial-services repository, offers a separate tool for each of several deal documents. The questions below lead to the right one.

**Do you need a short description that does not name the company?** Use `/teaser [company]`. Its output is a company teaser that is anonymous and one page long.

**Do you need the complete memorandum?** Use `/cim [company]`, which drafts a Confidential Information Memorandum (CIM). The document has an executive summary, a business overview, financial analysis and market positioning. Drafting CIMs is also the job of the cim-builder skill.

**Do you already have a CIM and want a data pack?** The datapack-builder skill builds data packs from CIMs and filings.

**Do you need to identify possible buyers?** Use `/buyer-list [company]`, which assembles the buyer universe for the company and covers both strategic and financial buyers.

**Do you need bid instructions?** Use `/process-letter [deal]`. It drafts bid instructions and process correspondence, and its argument is a deal rather than a company.

**Do you need to see where current work stands?** Type `/deal-tracker` with nothing after it. It tracks live deals, their milestones and action items.

Whichever tool you pick, the repository's notice applies: nothing in it is investment, legal, tax or accounting advice, and you are responsible for verifying outputs and for compliance with the laws and regulations that apply to your firm.